**`chunk_link` and `correct_chunks` in the Claude Cookbook RAG evaluation**

`chunk_link` is the metadata key that `evaluate_retrieval`, a Python function in the Claude Cookbook guide "Retrieval augmented generation", reads first to identify each retrieved chunk. When that key is absent it uses `url`, and when both are absent it uses an empty string. Each evaluation item lists its ground-truth links under `correct_chunks`. The number of true positives, meaning retrieved chunks that are correct, is the size of the intersection of the two sets.

```python
retrieved_links = [
    chunk["metadata"].get("chunk_link", chunk["metadata"].get("url", ""))
    for chunk in retrieved_chunks
]
correct_links = set(item["correct_chunks"])
true_positives = len(set(retrieved_links) & correct_links)
```